**Pinned to Claude Java SDK 2.50. Enough for header-free file uploads?**

*Terse version: I want `client.files()`, no beta header. Do I need to bump the dependency?*

Yes, bump it. Using the Claude Files API through `client.files()` without a beta header requires Java SDK 2.56.0 or later, and 2.50 is below that. The Files API is out of beta, so after upgrading you don't send the old `files-api-2025-04-14` header. An upload then looks like this, with `client` as your SDK client:

```java
FileMetadata meta = client.files().upload(
    FileUploadParams.builder()
        .file(Paths.get("/path/to/doc.pdf"))
        .build());
```

`FileMetadata` and `FileUploadParams` both come from `com.anthropic.models.files`. The same `client.files()` entry point also provides `.list()`, `.delete(String fileId)`, `.download(String fileId)` and `.retrieveMetadata(String fileId)`.